Felix, a platform engineer, learned that files mentioned with `@` skip his `PreToolUse` hooks, since including them involves no tool call. He wants one vendor folder kept out entirely, and he wants his hooks to run on mentioned files.

Claude Code has a control for each goal. For the folder, he adds a `Read` deny rule, and Claude Code doesn't include a file that the rule matches.

For the hooks, he sets `CLAUDE_CODE_DISABLE_FILE_MENTIONS=1`. This stops `@` file and directory references in messages from including content, even for paths his hooks don't check. Matching hooks then run before Claude opens a referenced path with a tool such as `Read`. The variable needs Claude Code v2.1.299 or later and goes in the shell or the `env` block of user or managed settings; project and local settings are ignored.